# Worked example: filling the prompt cache without generating a reply

A developer uses the Claude Message Batches API (beta `POST /v1/messages/batches`) to grade essays against a long rubric. She wants a request that only populates the prompt cache and produces no text. Four settings in the request's `params` are involved.

**The rubric.** She makes it the system prompt, which a request includes through the top-level `system` parameter of its Messages API `params`.

**The cache marker.** She sets the optional top-level `cache_control` parameter. It automatically applies a cache_control marker to the last cacheable block in the request, so she does not have to attach the marker to that block by hand.

**The output limit.** She sets `max_tokens` to `0`, the smallest value allowed:

```json
{"max_tokens": 0}
```

With that value in `params`, the request populates the prompt cache without generating a response. Her grading requests use a positive `max_tokens`, since they need written output.

**The check.** Suppose a later grading request does not appear to benefit from the cache. She adds the optional `diagnostics` parameter to it and supplies `previous_message_id` to point at the earlier request. The response now includes `diagnostics.cache_miss_reason`, an explanation of any prompt-cache divergence between the new request and the prior one.

Each setting has one job in this setup: `system` carries the instructions, `cache_control` places the marker, `max_tokens` of `0` suppresses the reply, and `diagnostics` reports why a miss happened.